**I use Claude for free and someone gifted me a paid plan. Is there a waiting period, or some cut-down trial version, after I redeem it?**

Neither. When a free Claude user redeems a Claude gift subscription, the account is upgraded to the gifted plan immediately, and it has full access for the duration of the gift. The same is true for a brand-new user who creates a Claude account during redemption. If the gift is for the Pro plan, for instance, your account is on Pro as soon as you confirm the redemption. Redeem it on the web, through the gift email or link or at claude.ai/gift/redeem, because gift subscriptions can't be redeemed in the Claude mobile app.